Before attaching a repository to a session on a self-hosted Claude Managed Agents server, check that it fits. A repository in a GitLab subgroup can't be used, since URLs allow a single owner and a single repository name. A renamed repository's old URL fails because redirects are refused. SSH and Git LFS are both unsupported. Authentication is HTTP Basic with the token as the password, so the host has to accept it with the username `x-access-token`.